**Three `store.*database_url` settings in our config. Do they have to match?**

*On self-hosted Claude Managed Agents 0.17.0 we have `store.database_url`, `store.control_database_url`, and `store.listen_database_url`. I thought each was meant to have its own database.*

They need to reach the same one. For an upgrade from 0.17.0 or earlier, connection strings that lead to different databases cause the migration or the server to fail.

Treat `store.database_url` as the reference. If you set `store.control_database_url`, point it at that same database, and do likewise for `store.listen_database_url` if you set it. Compare where each string actually lands before you upgrade, and correct any mismatch in the new release's files.